A development director at a regional food bank keeps the organization's records in Blackbaud and does much of her drafting and planning in Claude. Before a board meeting she finds herself switching between the two and wonders whether Claude could look at those records itself.

The Claude marketplace on claude.com lists a Blackbaud plugin for this purpose. Its short description reads "Search, explore, and query Blackbaud data," and the listing says that it lets users query, explore and combine Blackbaud data directly from Claude. The word "directly" is the part that addresses her problem, since the lookup happens from the place where she is already working.

To get started, she opens the plugin's page at https://claude.com/marketplace/plugins/blackbaud and selects "Add to Claude," a link that opens in a new tab.